**Way to start Claude Code without loading my local settings, but keep the user and project ones?**

Yes, with the `--setting-sources` CLI flag. It takes a comma-separated list of the setting sources that Claude Code should load, and the three names to choose from are `user`, `project`, and `local`. For your case, list the two you want and leave out `local`:

```bash
claude --setting-sources user,project
```

Don't confuse it with the similarly named `--settings` flag. That one supplies setting values through a JSON file or an inline JSON string, while `--setting-sources` selects which sources get loaded.